**`anthropic-version` and `anthropic-beta` on Archive Agent**

`anthropic-version` and `anthropic-beta` are the two headers defined for Archive Agent, the beta endpoint that archives a Claude Managed Agents agent on Amazon Bedrock (`POST /anthropic/v1/agents/{agent_id}/archive`). Both are marked optional. They differ in type: `anthropic-version` takes a string, while `anthropic-beta` takes an array of `AnthropicBeta` values. Anthropic's curl example for the endpoint includes both of them.